**Our feed is full of `claude_artifact_published` events for artifacts that I know are private. Did they all leak? I assumed "published" always meant public.**

"Published" doesn't always mean public in the Compliance API activity feed (`GET /v1/compliance/activities`). For an artifact created outside a chat, `claude_artifact_published` is recorded when the artifact is saved, and that includes saves of private artifacts. For some artifacts it also covers edits to stored content that make no new version. Don't expect a one-to-one match with saves either: those edits, along with automatic saves made while a person keeps editing, may be recorded periodically for that person instead of once per save. The "made publicly viewable" meaning belongs to artifacts created in a chat.